Investigating a short spike by project calls for buckets finer than a day, which tightens the limits in the Usage and Cost Analytics API (beta header `analytics-usage-cost-2026-08-24`). Only one project tag can be grouped, and no other dimension like `model` can join, although `cost_type` and `token_type` are exempt from that rule. For a window of up to 3 days, set `time_bucket_width` to `1h`; the value `1m` is available when the range is 6 hours or less.